A finance partner reviewing a software team's bills notices that tokens aren't all charged at the same rate. He asks the tech lead what the company is really buying when it pays per token for Claude Code.

Lydia Hallie answers this in "Maximizing the value of your Claude Code sessions," published August 14, 2026. Billing is per token, but what is being paid for is inference: the time a GPU, a TPU, or whatever hardware the model runs on takes to run the model over those tokens.

Three things decide how much of that time a token takes. The first is which model is running, since a bigger model does more work. The second is whether the token is input, going into the model, or output, coming out of it. The third is whether the token was cached, meaning the server could load stored state instead of computing it.